**A second attempt can fail or destroy the comment**

Two outcomes are possible when someone saves again, and neither helps. The save may be refused once more, even after a reload and even for an Owner or any other member who can attest. Or it may be accepted, in which case the stored comment can be deleted unseen. Both risks attach to the refusal on the Security posture page in claude.ai for a comment that the organization cannot see, so nobody should retry.